A web developer for a music academy asks the SDK to show a teacher's camera feed. The call finishes without complaint, but no video appears in his layout.

He is working with the Zoom Video SDK for web. As the Video SDK troubleshooting guide in the partner-built Zoom plugin for Claude (anthropics/knowledge-work-plugins) shows, `stream.attachVideo(userId, VideoQuality.Video_360P)` is awaited and returns a video element. The app must add that element to the page itself:

```javascript
const videoElement = await stream.attachVideo(userId, VideoQuality.Video_360P);
container.appendChild(videoElement);
```

Here `stream` is the media stream from `client.getMediaStream()`, `userId` identifies the participant, and `container` is the page element that should hold the video. Failing to append the returned element to the DOM is one of the three causes the guide lists for video that shows black or nothing.